Success criteria count as unambiguous in an eval case when they pass a two-expert test: show the same model output to two independent domain experts, and both reach the same pass or fail. Apply the test to sampled cases before trusting an eval that compares Claude models, prompts or configurations. A criterion like "write a good summary" fails it, because "good" leaves room for reasonable disagreement, and the scores then carry the grader's opinion as much as the model's capability.